**Q: Who writes the first version of proof.md in a `/math-proof:siege` run, and what if the file never shows up?**

The draft step of the siege skill's proof tail (its closing phase) launches one `math-proof-judge` sub-agent with a prompt called the DRAFT BRIEF, and that judge writes DIR/proof.md in the run directory. When the file is missing at the end of the step, the draft judge is launched one more time with this added first paragraph: "DIR/proof.md was not written; write it now from the material named below." If proof.md still does not exist, the run stops and reports. In the case where no wave of workers ever ran, recorded as R = 0, the brief tells the judge to work from the summary and ledger.